Pulling a stored prompt prefix out of Claude's prompt cache does two things at once: it reads the prefix and refreshes it. Anthropic bills that combined action under the label "Cache hits and refreshes." Putting a prefix into the cache is billed separately, and the label depends on which cache receives it. A write to the 1-hour prompt cache falls under "1h cache writes," whereas a write to the 5-minute prompt cache falls under "5m cache writes." All three are quoted in USD per million tokens (MTok).